Promoted to platform owner at a chain of tutoring centers, a developer now looks after the company's whole Claude organization and wants a map of what can be managed by code.

Organization management on Claude Platform is the Admin API, and its documentation spans six pages under `https://platform.claude.com/docs/en/`:

- Guide, `manage-claude/admin-api.md`: authentication, SDK/CLI usage, and member, invite and key management.
- Reference, `api/admin.md`: endpoint parameters, responses and pagination.
- Workspaces, `manage-claude/workspaces.md`: create, list, archive and member management.
- Rate Limits API, `manage-claude/rate-limits-api.md`: organization and workspace rate limit reports.
- WIF administration, `manage-claude/wif-admin-api.md`: service accounts, federation issuers and federation rules.
- Usage & Cost Reports, `manage-claude/usage-cost-api.md`: the legacy `usage_report` and `cost_report` endpoints, which are curl-only and not in the SDKs.

The guide is a sensible first stop, because it explains authentication.